**Why a cloud task can't browse with the desktop app closed**

Running a task on Anthropic's servers does not remove every dependency on your computer. If you want Claude to operate a browser during a Claude Cowork task, keep the Claude Desktop app open on your machine, even though the session itself is in the cloud. Web and mobile sessions reach the browser through that app. This capability, called browser use, is one of several Cowork features that touch your computer and share this requirement, alongside local file access, local connectors, and computer use.